**Looking up one Managed Agents deployment**

A developer who already knows the ID of a Claude Managed Agents deployment and wants to read that deployment back sends an HTTP GET to `/v1/deployments/` followed by the ID. Deployments are configured agent instances tied to an environment, credentials, initial events and an optional schedule. In the Claude API this operation belongs to the Managed Agents beta and is named Get Deployment, written `GET /v1/deployments/{deployment_id}`.